Follow-up questions are the norm in a home electrical DIY chat app. Its retry code works for a single message: `claude-haiku-5-5` declines, and `claude-sonnet-5-5` answers. On the user's next message, though, the app starts again from the top of its model list.

On Claude Platform, a declined request returns `stop_reason: "refusal"`, and once a second model has answered it, the conversation should stay with that model. The app saves `response.model` alongside the conversation and passes it as `model` on later turns. With the Python SDK:

```python
conversation_model = response.model  # saved with the conversation

response = client.messages.create(
    model=conversation_model,
    max_tokens=1024,
    messages=messages,
)
```

Here `messages` is the app's conversation so far. After the exchange described above, the saved value is `claude-sonnet-5-5`, so the user's follow-ups go to Claude Sonnet 5.5.